**Q: Pre-flight checklist for a hand-written schema, Claude structured outputs?**

Structured outputs constrain Claude's response to the JSON schema sent in `output_config.format`. Before a raw schema goes to the Claude API, make two changes. First, set `additionalProperties` to `false` on every object, which includes objects nested inside others:

```json
{
  "type": "object",
  "properties": {
    "customer": {
      "type": "object",
      "properties": {"email": {"type": "string"}},
      "required": ["email"],
      "additionalProperties": false
    }
  },
  "required": ["customer"],
  "additionalProperties": false
}
```

Second, take out any JSON Schema features that structured outputs don't support. The API doesn't ignore them: a request containing one returns a 400 error. While you are editing, also delete keywords that aren't JSON Schema at all, with OpenAPI's `nullable` as the typical example.